**I figured the MCP Connector type in Claude Tag is the general "sign in with OAuth" option for any API. Correct?**

It's narrower than that. The **MCP Connector** credential type (MCP stands for Model Context Protocol) is an OAuth sign-in to one of two things: a provider offered in the form's picker, or a remote MCP connector your organization has added on claude.ai. It can't connect other OAuth APIs.

When it does apply, an admin signs in once and the agent acts as that account. For a remote MCP connector there's an alternative: you can send fixed headers instead of signing in. The custom connector form has separate types for JWT bearer and client credentials OAuth flows.